Tickets for a planetarium's evening shows are sold on a page that Claude Opus 4.5 generated. The copy promises a tour of the night sky, but everything sits on one solid navy fill, and the developer has been hunting for stock photos to paste behind it.

A prompt instruction addresses this more directly. Anthropic's sample `<frontend_aesthetics>` system prompt, a snippet for getting creative rather than generic front ends, treats backgrounds as one of its four focus areas, alongside typography, color and theme, and motion. It tells Claude to build atmosphere and depth instead of defaulting to solid colors, and it names three ways to do so: layered CSS gradients, geometric patterns, and contextual effects that match the overall aesthetic.

```text
- Backgrounds: Create atmosphere and depth rather than defaulting to solid colors. Layer
CSS gradients, use geometric patterns, or add contextual effects that match the overall
aesthetic.
```

The developer places the snippet in the system prompt and describes the planetarium setting in the request, so that a contextual effect has a context to match.